Seccomp profiles and Linux security modules harden a container that runs a local Model Context Protocol (MCP) server. A seccomp profile limits the system calls the container can make. A Linux security module such as AppArmor or SELinux limits what it can reach. Often this takes no more than enabling your distribution's defaults. The steps beyond that are running servers under a microVM or in a separate user account, and pairing isolation with network controls so the sandbox cannot exfiltrate what little it can see.